One Linux host at a boat-repair yard runs the containers that connect Claude to the parts catalog. To add a second set for the work-order tool, the developer plans to reuse the folder that is already there.

Each extra MCP tunnel stack install for Claude Enterprise needs a directory of its own. Docker Compose names a project after its directory, so the directory that holds `docker-compose.yaml` must carry the new install's name, for example `mcp-tunnel-3`. Reusing the name of an existing `mcp-tunnel` install can replace the running stack. A team on Helm also starts in a new directory, for a different reason: the existing install then keeps its `values.yaml` and `rendered.yaml`. The yard's developer creates a directory named `mcp-tunnel-3` and puts the second deployment there.